**Plugin users report missing packages**

Ingrid wrote a Claude Code plugin that needs several npm packages, and she installs them in a `Setup` hook. Colleagues who simply run `claude` find the packages missing.

The `Setup` event fires only with `--init-only`, `-p --init`, or `-p --maintenance`, not on every launch, so a plugin can't depend on it alone. The practical pattern is to check for the dependency on first use and install it when it is absent. A hook or skill can test the plugin's persistent data directory:

```bash
if [ ! -d "${CLAUDE_PLUGIN_DATA}/node_modules" ]; then
  cd "${CLAUDE_PLUGIN_DATA}" && npm install
fi
```

This sketch assumes that Ingrid has placed her package manifest in that directory. If she distributes the plugin through a marketplace, she may not need the check, because Claude Code installs eligible Node.js package dependencies automatically when it caches the plugin.